**`coworkEgressAllowedHosts` left unset: change in Claude Desktop v4.16336.0**

`coworkEgressAllowedHosts`, Claude Desktop's managed list of allowed hosts, changed its unset behavior in v4.16336.0 (2026-11-03). On a device whose only configuration is a local file, even a file copied there by a script, leaving the key unset stopped keeping the Code tab's shell commands off the network. The exception is a device where `blockReadsOutsideWorkingDirectories` is on. An empty list still allows no host for shell commands where Claude Code's sandbox runs. Cowork and Chat were not changed by the release.